A greenhouse monitoring app lets Claude read sensors through a function on the developer's server. When a sensor is offline the function throws, the client stops, and Claude never hears back. In Claude Managed Agents, such a function is a custom tool, and its output returns in a `user.custom_tool_result` event. The Python reference loop (`anthropic` 2.19.0+, Python 3.11+) reports failures through that same event:

```python
is_error = False
try:
    text = await call_tool(call.name, call.input)
except Exception as error:
    text, is_error = f"Tool failed: {error}", True
event = {
    "type": "user.custom_tool_result",
    "custom_tool_use_id": call.id,
    "content": [{"type": "text", "text": text or "(no output)"}],
    "is_error": is_error,
}
```

`call` is the `agent.custom_tool_use` event and `call_tool` is the developer's async function. An exception becomes text with `is_error` true, and empty text is replaced by "(no output)". The event goes out with `sessions.events.send(session.id, events=[event])` on the beta sessions client.